An events-ticketing startup restores saved Claude API requests in Go with `param.Override[anthropic.MessageNewParams](...)`, and new hires keep asking what that line is for. The team wants something that reads as "resend this stored JSON."

The Anthropic Go SDK offers `param.SetJSON`, which attaches raw JSON to a parameter struct. It is the preferred choice over the more general `param.Override[T](any)` when rebuilding parameters from stored JSON, for two reasons: the type parameter doesn't have to be written out, and the round-trip intent is explicit. The team first checks its dependency, since `param.SetJSON` requires SDK v1.20.0 or later.

```go
import "github.com/anthropics/anthropic-sdk-go/v2/packages/param"

var params anthropic.MessageNewParams
if err := params.UnmarshalJSON(b); err != nil {
	panic(err)
}
param.SetJSON(b, &params)
```

After these calls, `params` marshals to the bytes in `b`, not to its fields.